**We spent months tuning the narrator voice for our audio travel guides. The model upgrade is just a name change, so can we skip editorial review?**

Keep the review. Prose style in long-form writing might shift with any new model, and Claude Sonnet 5 is no exception. It performs well out of the box on existing Claude Sonnet 4.6 prompts, but a product that relies on one specific voice should have its style prompts re-evaluated against the new baseline.

A practical check is to run your current style prompt on Claude Sonnet 5, read several full-length guides, and compare them with the voice you approved. Where the narration has moved, revise the prompt wording. Use instructions for this, since setting `temperature` returns a 400 error on Claude Sonnet 5.